An economist at an insurance company is drafting a note on euro rates. He wants to separate the part of a swap rate that reflects inflation from the part that remains once inflation is taken out.

The fifth step of `/analyze-swap-curve`, called decomposing real rates, makes that split. The command comes from the partner-built LSEG Financial Analytics Plugin in the anthropics/financial-services GitHub repository. It calls the LSEG tool `inflation_curve` for the chosen currency in two stages, search and then calculate. With the inflation breakevens in hand, it computes a real rate at each tenor (maturity):

```
real swap rate = nominal swap rate minus inflation breakeven
```

The nominal swap rates come from an earlier step that prices swaps with `ir_swap`. The real rate decomposition appears in the final output alongside the swap curve table, curve metrics and trade recommendations.